Fine-grained tool streaming, the Claude feature that delivers tool input without server-side buffering or JSON validation, is available through the Messages API on seven platforms. They are the Claude API, Amazon Bedrock, Amazon Bedrock (bedrock-runtime), Claude Platform on AWS, Claude Models on Google Cloud (Anthropic managed), Claude Models on Google Cloud (Google managed), and Microsoft Foundry. All models are supported on each one.